Three tools in one Claude marketplace plugin carry the word "wishlist": `get_partner_wishlist`, `invite_wishlist_companies` and `open_wishlist_invite_picker`. The last two also have "invite" in their names. A separate tool, `search_crossbeam_knowledge`, closes the tool list and carries the name of the plugin that supplies all four, Crossbeam.